**Listing real-time and tracked locations in Zoom Phone**

Real-time location for users and real-time location for IP phones are read with separate granular OAuth scopes on the Zoom Phone Dashboard. Users map to `phone:read:realtime_location_users`, while IP phones map to `phone:read:realtime_location_devices`, whose name says "devices" rather than "phones". Tracked locations use `phone:read:list_tracked_locations`. All three end in `:admin` or `:master`, per the `granular-scopes.md` reference in the partner-built Zoom plugin of the anthropics/knowledge-work-plugins repository.